**PKCE in MCP authorization**

PKCE is a mechanism in which an OAuth client creates a secret verifier-challenge pair, so that only the original requestor can exchange an authorization code for tokens. It helps prevent authorization code interception and injection attacks. The Model Context Protocol (MCP) authorization specification, version 2026-07-28, gives MCP clients two duties here. They MUST implement PKCE according to OAuth 2.1 Section 7.5.2, and they MUST verify PKCE support before proceeding with authorization.